**Checking a workbook someone else built**

A finance manager inherits a forecasting workbook from a colleague who has left. He suspects a few formulas are wrong, but he is unsure whether to examine one suspicious block of cells or everything.

The `audit-xls` skill, included in the GL Reconciler plugin in the Claude marketplace, handles either choice. Its listing says it audits a spreadsheet for formula accuracy, errors and common mistakes. The audit can be scoped three ways: to a selected range, to a single sheet, or to the entire model.

The listing also says the skill includes financial-model integrity checks, and it names balance sheet balance ("BS balance") as one of them. The manager could point `audit-xls` at the suspicious range first, then widen the scope to the sheet or the entire model to check the rest of the workbook.